**One change I want to evaluate for my Claude API batch job is packing more items into each request. Do I time it the same way as the other latency changes?**

No, this is the exception. Ordinarily a measured latency search (many speed changes weighed on an eval) settles total concurrency up front, together with the decision rules, and holds it fixed from the first run to the last.

That changes when the lever under test is concurrency itself or the number of items per request, as in your case. For those levers, time the whole job, and do it at the concurrency production uses. Your other changes stay at the fixed total concurrency you set for the search.